Self-hosted sandboxes are the Claude Managed Agents option (`config.type: "self_hosted"`) that runs bash commands, file operations and code inside a container you operate. What stays in your environment is the filesystem contents and the sandbox's network egress, meaning its outbound traffic. That boundary has limits. The inputs and outputs of tool calls are passed to Anthropic's control plane so that the model can see results, and the `web_search` and `web_fetch` tools execute on Anthropic's servers, not in your container.